**Which container's logs matter in the `mcp-tunnel` Deployment when the end-to-end check fails?**

Read both. The Deployment that Anthropic's Helm chart creates for an MCP tunnel has an `mcp-proxy` container and a `cloudflared` container, and the `-c` flag selects which one `kubectl` shows:

```bash
kubectl -n mcp-tunnel logs deploy/mcp-tunnel -c mcp-proxy
kubectl -n mcp-tunnel logs deploy/mcp-tunnel -c cloudflared
```

The end-to-end check means using `https://<route>.<your-tunnel-domain>/<path>` in a Managed Agent session or a Messages API request. When that attempt fails, these pod logs are the place to look, alongside the MCP tunnels troubleshooting guide. MCP tunnels on Claude Platform are in research preview.